**Q: I read the Legal Builder Hub `uninstall` skill in claude-for-legal and it's really short. Where do the actual removal steps live?**

They live in a separate reference skill called `skill-manager`. The `uninstall` skill instructs Claude to run the `uninstall` workflow from `skill-manager` against whichever skill the user named. It also tells Claude to load `skill-manager` before doing substantive work, because that reference skill holds the detailed workflows for three operations: uninstall, disable and re-enable. What the `uninstall` skill itself contributes is the entry point, the safety rules Claude must follow, and the suggestion to use `/legal-builder-hub:disable` when the user wants to keep the files.